Questions about how state relates to a Model Context Protocol (MCP) transport have a dedicated lesson on Claude Academy, titled "State and the StreamableHTTP transport". It is the third of three lessons devoted to StreamableHTTP, and it comes after one lesson on the other transport covered, STDIO. Together these four transport lessons belong to "Model Context Protocol: Advanced Topics", which teaches those two transports.